HTTP 409 is what the Claude API's beta Create Federation Issuer endpoint (`POST /v1/organizations/federation_issuers`) returns when another federation issuer in the organization already uses the requested identifier. No two issuers in one organization can share it. The admin picks the identifier as a slug, such as `github-actions`, built only from lowercase letters, digits and hyphens, with at least 1 and at most 255 characters. The body parameter that carries it is `name`.